`advisor` is its own member of the `multiagent_20261001` block in Claude Managed Agents (beta), separate from `subagents` and `workflows`. It configures an advisor, which the agent consults mid-turn. An advisor does not count as a roster entry and is not listed in `subagents.predefined_agents`, where the valid forms are an agent ID string, an agent reference and `{type: "self"}`. The member takes the shape `advisor: {"type": "enabled", "model": ...}`. Advisor models are not available on Amazon Bedrock.